An organization's settings for fast mode, Workflows and routines in Claude Code each leave their own record when they change. The Claude Compliance API lists those records at `GET /v1/compliance/activities`, nested in the `updates` of a `ClaudeOrganizationSettingsUpdated` activity, with the earlier state in `previous_value` and the later state in `current_value` as a boolean or null. Fast mode changes have the `type` `"claude_code_fast_mode_enabled"`, Workflows changes have `"claude_code_workflows_enabled"`, and routines changes have `"claude_code_routines_enabled"`.